**`createBreakoutRoom` and related methods (Zoom Meeting SDK Web Client View)**

`ZoomMtg.createBreakoutRoom` creates breakout rooms in the Zoom Meeting SDK Web Client View from a `rooms` array of objects with a `name`. `openBreakoutRooms({})` and `closeBreakoutRooms({})` open and close them. `joinBreakoutRoom` takes a `roomId`, and `leaveBreakoutRoom({})` exits. `moveUserToBreakoutRoom` moves a user to a `roomId`; the Zoom plugin's `zoom-meeting-sdk-web-client-view` skill writes its other key as `oderId`. `getBreakoutRoomStatus` reports through a `success` callback.

```javascript
ZoomMtg.createBreakoutRoom({
  rooms: [{ name: 'Room 1' }, { name: 'Room 2' }]
});
ZoomMtg.openBreakoutRooms({});
ZoomMtg.closeBreakoutRooms({});
ZoomMtg.joinBreakoutRoom({ roomId });
ZoomMtg.leaveBreakoutRoom({});
ZoomMtg.moveUserToBreakoutRoom({ oderId, roomId });
ZoomMtg.getBreakoutRoomStatus({
  success: (res) => console.log(res)
});
```